The crop tool recipe in the Claude cookbook contains a working tool definition for cropping images. It's located at https://platform.claude.com/cookbook/multimodal-crop-tool. Claude Sonnet 5.5 reads dense charts and technical drawings markedly more accurately when it has a way to crop, zoom, or run code on the image. On charts such tools help at every effort level, while on technical drawings they help only from `high` effort up.